**Q: My commerce agent has rules scattered across the system prompt, skills and tool descriptions. Which placements does the commerce-builder plugin treat as mistakes?**

Its commerce-architecture skill warns against two.

The first is putting a rule that applies on most turns in a skill. A skill is a `SKILL.md` procedure loaded on demand, meant for the minority of requests that need multiple steps. Most-turns rules, such as cart and checkout, tool order or trust rules, belong in the static prompt, built by `build_static_system` in each role's `prompt.py`.

The second is putting a rule for a single tool in the prompt. A rule that applies while one call's arguments are being filled in belongs in that tool's description, in `build_tools` in each role's `tools/registry.py` of anthropics/commerce-agents.